Before ordering quartz countertops, a buyer may want to know how the brands hold up in practice. Useful questions include whether contractors report trouble with installation, whether owners complain of stains or etching years later, and whether there is a history of recalls or quality problems. Investigating products and materials this way ahead of a purchase is a job for the Research feature in Claude.